# Code review: an event loop for Claude Managed Agents

The submitted Python code drives a Claude Managed Agents session, which is one run of an agent in a container. `task_events` is a list holding a `user.message` event.

```python
client.beta.sessions.events.send(session_id=session.id, events=task_events)
with client.beta.sessions.events.stream(session.id) as stream:
    for ev in stream:
        if ev.type == "session.status_idle":
            break
```

**The send comes too early.** The stream is a server-sent event (SSE) connection that the `with` block opens. Events that fire between the send and the opening of the connection can be lost. Anything sent inside the block is guaranteed to be observable, so move the send there.

**The exit condition is too broad.** A session emits `session.status_idle` whenever it waits for input. That includes the end of a turn, and it also includes a custom tool call awaiting a response, which is the `requires_action` case. Check `stop_reason.type` and leave only on `"end_turn"`.

**Termination is ignored.** Add a break on `session.status_terminated`.

**Nothing is displayed.** Text arrives in the `content` blocks of `agent.message` events, and `agent.tool_use` events carry the tool's name.

Suggested revision:

```python
with client.beta.sessions.events.stream(session.id) as stream:
    client.beta.sessions.events.send(session_id=session.id, events=task_events)
    for ev in stream:
        match ev.type:
            case "agent.message":
                for b in ev.content:
                    if b.type == "text":
                        print(b.text, end="")
            case "agent.tool_use":
                print(f"\n[{ev.name}]")
            case "session.status_idle" if ev.stop_reason and ev.stop_reason.type == "end_turn":
                break
            case "session.status_terminated":
                break
```

The guard tests that `ev.stop_reason` is present before reading its `type`. This `match ev.type:` block is the canonical streaming pattern for the beta sessions API. The Claude Cookbook packages it in its `utilities.py` as `stream_until_end_turn(client, session.id)`, which its other notebooks import in place of a repeated loop.